**Preserved thinking and sensitive or untrusted content**

Preserved thinking, which governs whether models such as Claude Opus 5.6 can use thinking blocks from earlier turns, comes with two handling rules. First, taking secrets, personal data, or injected text out of a history requires also deleting all thinking blocks that follow the spot where the material first appears; Claude continues without that reasoning. Second, a file your user wouldn't expect Claude to trust goes in a `tool_result` block and nowhere else.